**Am I right that the incident.io plugin lets Claude change an incident, such as its severity, and not only read it?**

You are right. The `incidents` skill in the incident.io plugin for Claude covers both reading and changing incidents in incident.io. Its scope includes an incident's status, severity, roles and fields. Updates and channel messages are part of it as well, and so is the AI investigation. The skill's description says to use it "whenever you're working with an incident in any way", which makes it the skill for incident work in general, whether you are looking up where an incident stands or altering its severity.